A support operations lead, Tomás, allowed one Claude identity on his team's internal gateway and assumed that covered the whole company. Then three colleagues opened a group DM with Claude, and the gateway turned its requests away.

Claude Tag runs more than one agent, and with federated agent access each agent's identity token carries its own subject, the value that a gateway or cloud rule can match. A new channel gets its own agent, except in cases such as a public channel shared across workspaces in an Enterprise Grid. Each group DM also gets its own agent, and so does each direct message from a member without a Claude account.

Because Tomás's gateway lists exact subjects, it refuses the group DM's agent. If Claude should use the gateway there, he adds that agent's full subject after confirming that it starts with his organization's **Subject prefix**.